Enrolling contacts in sequences, adding them to call lists and exporting them to the CRM work only after a workspace admin enables those actions under Settings → OAuth clients → Allowed actions. Salesforce opportunities must also be mapped into Common Room before the `roi-attribution` skill can be used. Both conditions sit on top of the basic requirement of the Common Room plugin for Claude: a connected, authenticated Common Room MCP server (`mcp.commonroom.io/mcp`), the primary data source for everything the plugin does.